Say `deploy-kit` relies on `audit-logger` from `your-shared-marketplace`, a marketplace other than its own. If a Claude Code user has already installed and enabled `audit-logger` at the same scope, `deploy-kit` installs with no change to any allowlist. Otherwise Claude Code, by default, won't install `audit-logger` for it, so that a marketplace can't silently pull in plugins from somewhere the user never reviewed. This is the default restriction on cross-marketplace dependencies.